**`data_residency` defaults in Create Workspace**

`data_residency` is the optional object that holds a Workspace's data residency configuration in the Claude API's beta Create Workspace endpoint (`POST /v1/organizations/workspaces`). When a request omits the object, three defaults apply: `workspace_geo` is `"us"`, `allowed_inference_geos` is `"unrestricted"`, and `default_inference_geo` is `"global"`. Written out in full, the default configuration looks like this:

```json
{
  "data_residency": {
    "workspace_geo": "us",
    "allowed_inference_geos": "unrestricted",
    "default_inference_geo": "global"
  }
}
```